**I've worked with Zoom's reporting API a fair bit, and I'd expect the report on active and inactive hosts to sit under a path with "hosts" in it. Am I right?**

That guess is mistaken: the path says `users`. The partner-built Zoom plugin for Claude (repository anthropics/knowledge-work-plugins) has a REST API Reports reference, and it gives the Zoom Active/Inactive Host Report as:

```bash
GET /report/users
```

Unlike the meeting and webinar report endpoints listed in the same reference, this one has no ID placeholder such as `{meetingId}` or `{webinarId}` in its path.